Chunking, the splitting of a meeting transcript into smaller parts before a model handles it, was an error-prone requirement with several models tested by one wealth management AI company. Claude removed that requirement because it took a full meeting transcript in one request. The company reporting this is Nevis, which chose Opus 4.5 and Haiku 4.5 for its platform for financial advisors, and the comparison covers only the other models that Nevis itself evaluated.